**Q: I usually think an idea through alone and only then hand Claude a finished brief. Any reason to do the messy early thinking in Claude Cowork instead?**

Anthropic recommends it with Claude Fable 5. Brainstorming in Claude Cowork gives the model your real material, since it can read the files you've shared and use the tools you've connected while you talk. Anthropic says Claude Fable 5 notices gaps in an idea while the idea is still easy to change and shows you directions you hadn't considered. There is also a benefit at the handoff. When the task begins in the same conversation, Claude Fable 5 already carries the goal you settled on, the constraints you named and the decisions you made along the way.